A flash-sale retailer wants to see Claude spend hour by hour across a sale weekend. Until now, its developer approximated that by multiplying hourly token counts by prices in a spreadsheet.

The cost endpoint of the beta Usage and Cost Analytics API accepts `1m` and `1h` buckets, along with every filter, so the hourly figures come directly. With the Python SDK:

```python
client = anthropic.Anthropic()

rows = client.beta.organization.analytics.cost.list(
    starting_at="2026-09-05T00:00:00Z",
    ending_at="2026-09-07T00:00:00Z",
    time_bucket_width="1h",
    group_by=["model"],
    limit=1000,
)
```

The parameter is `time_bucket_width`, replacing `bucket_width` from the legacy Usage and Cost API. The legacy parameter fell back to `1d`; the new one has no default. Leaving it out yields totals for the whole range, so his existing daily reports must now pass `time_bucket_width=1d` explicitly. Setting any width also makes `ending_at` required.